**Q: On Claude Haiku 5.5 I'd like to prune one long, unhelpful thinking block from turn three of five and keep the others. Allowed?**

No, that leaves a gap. Under preserved thinking on the Claude API, which also covers Claude Fable 5.1/5.2, Mythos 5.1/5.2, Opus 5.5+ and Sonnet 5.5+, the thinking blocks you replay must form a contiguous window of the original sequence. With blocks 1 through 5, keeping 3–5, 1–3 or 2–4 is fine, since those drop only from the front, the back or both. Keeping 1, 2, 4 and 5 fails block 4, the one after the gap. Reordering blocks fails too. The migration script `prefix_diff.py` reports these cases as `CHAIN-BREAK`.